Deployment can break a Zoom App that ran correctly on a developer's machine, and three checks address that case. Cookies should carry SameSite=None and Secure=true, HTTPS should be set up, and the app's domain allowlist in the Zoom Marketplace should have been brought up to date. These checks form the post-deployment branch of the Quick Diagnostic Workflow that the Zoom plugin for Claude supplies for the Zoom Apps SDK.